Claude Whiteboards, a beta feature offering a shared board for thinking through ideas with Claude, has a way to focus on a single area. Drag across a region of the board, and you can ask Claude about just that part instead of the whole board. On a launch-planning board, for example, you could drag across one group of ideas and ask about it alone.